A `503` from the Claude Tag API (beta, Claude Enterprise only) is usually temporary, and a `500` is an internal error that follows the same procedure. Resend the unchanged request with exponential backoff, meaning growing waits between attempts, and limit the number of retries. This rule excludes requests that create a Claude Tag Bundle and requests for a Bundle's repositories or plugins.